**Looking up batch and cache prices for a Claude model**

On Claude Mythos 5.1, a model for verified organizations only, input costs $10 per million tokens (MTok) and output costs $50. Prompt caching has separate rates there: $12.50 / MTok for a 5m cache write, $20 / MTok for a 1h cache write and $0.25 / MTok for a cache read. The Batch API takes 50% off input and output. Cache read prices differ by model, so the $0.25 figure cannot be assumed for others. The full list, with caching rates and batch discounts included, is the Claude Platform Pricing page at https://platform.claude.com/docs/en/about-claude/pricing.